A finance director at a retail group has been shown three different automation pilots, and each team reports success in its own terms. She wants to know how another large company decides what an automated assistant is actually worth.

Rakuten states its answer in the description of its Code with Claude session on "AI-nization," the company's word for its drive to bring AI across the business. According to that description, Rakuten evaluates the value of an AI agent along two dimensions. The first is how autonomously the agent can run. The second is how broadly the agent can empower people across Rakuten's business.

Borrowing Rakuten's frame, the director can put two questions to each pilot team: how far does this agent get on its own, and how widely does it help people across the company? These are the two axes Rakuten names for its own evaluation.